**Partial period against a full one (report-builder gotcha)**

The report-builder gotchas file in Anthropic's Small Business plugin warns that setting month-to-date sales against a full prior month creates a false drop, and says owners have made staffing decisions off this mistake. Its bad example, run on July 27, reports USD 21,400 as "down 19% vs. June." The honest version labels the cutoff and compares the same days:

```
Sales — USD 21,400 month-to-date through Jul 27
        (June through the 27th: USD 19,800, up 8%)
```

The data is unchanged, yet the conclusion is the opposite.